**`Anthropic.ClaudeCode` (WinGet) and `@anthropic-ai/claude-code` (npm)**

`Anthropic.ClaudeCode` is the WinGet package for Claude Code, and `@anthropic-ai/claude-code` is its npm package, installed globally. Each name goes into its own package manager's uninstall command, chosen according to how Claude Code was installed.

A WinGet installation is removed with:

```powershell
winget uninstall Anthropic.ClaudeCode
```

A global npm installation is removed with:

```bash
npm uninstall -g @anthropic-ai/claude-code
```